A volunteer who maintains a nonprofit's scripts sometimes gets the same person on the signup list twice, or a row with bad details. He wants his Zoom account script to report which problem occurred.

The Zoom plugin for Claude (`anthropics/knowledge-work-plugins`) has an example `createUser` function in its "User and Meeting Creation Chain" guide. It uses axios to post to `https://api.zoom.us/v2/users` with the action `create`. The user type defaults to 1 (Basic) through `userInfo.type || 1`, and the password is optional.

Its error handling separates his two cases. HTTP 409 is read as the user already existing, HTTP 400 is read as invalid user data, and any other error is rethrown:

```javascript
if (error.response?.status === 409) {
  throw new Error(`User ${userInfo.email} already exists`);
}
if (error.response?.status === 400) {
  throw new Error(`Invalid user data: ${error.response.data.message}`);
}
throw error;
```